Human-agent handoffs are an Asana capability that passes work between AI agents and people in both directions. As Asana's Claude Marketplace listing describes it, agents do the work and send any decision that needs judgment to the person who owns that decision. The handoff also runs the other way: once people finish a step, agents pick up the next one.